spec.md and intent.md are committed side by side in Claude Academy's AI-native SDLC playbook. intent.md is the request that the product owner approved, and spec.md is the requirements and design spec that Claude produced from it. Keeping the two together gives a paired record: what was asked for and what was decided. The commit is a step in the playbook's requirements and design play, following the product owner's work on the flagged concerns.